A real estate firm answers tenant questions through the Messages API, and its calls get preferential handling under a capacity contract signed earlier. A developer is planning to move the maintenance ticket workflow to Managed Agents and has assumed in her design notes that the same handling carries over.

That assumption needs to come out. The preferential handling is Priority Tier, one of the Claude API's service tiers, in which requests are prioritized over all others. Service tiers work on the Messages API, where the `service_tier` parameter accepts `"auto"` or `"standard_only"`. For Managed Agents they are not available.

If the ticket workflow must draw on the firm's Priority Tier capacity, it has to send Messages API requests. The firm can use the tier through its contract end date. Service tiers are legacy, and new commitments cannot be purchased.